**Q: I'm attaching a workspace to a telemetry destination with the Anthropic Python SDK. The destination comes first in the URL, so I pass `add(destination_id, workspace_id)`, right?**

No. The `workspace_id` comes first, and `destination_id` is keyword-only, so it has to be passed by name. The beta method's signature is `client.beta.organization.telemetry_destinations.workspaces.add(workspace_id, *, destination_id)`, and `remove(workspace_id, *, destination_id)` follows the same pattern.

```python
# client is your Anthropic Python SDK client
workspaces = client.beta.organization.telemetry_destinations.workspaces

added = workspaces.add(workspace_id, destination_id=destination_id)
removed = workspaces.remove(workspace_id, destination_id=destination_id)
```

`add` sends POST /v1/organizations/telemetry_destinations/{destination_id}/workspaces/{workspace_id} and returns a `BetaTelemetryDestinationWorkspace`. `remove` sends DELETE to the same path and returns a `BetaDeletedTelemetryDestinationWorkspace`.